Nadia, a freelance bookkeeper, wrote an invoice-reconciliation procedure and saved it on her laptop as `~/.claude/skills/reconcile/SKILL.md`. She wants it to run on a schedule and is choosing where to set that up.

Her file is a personal skill in Claude Code: instructions stored under her home directory. Whether a session sees that folder depends on the type of session:

| Session | Reads `~/.claude/skills/`? |
| :- | :- |
| Cowork session | No |
| Claude Code cloud session | No |
| Cloud scheduled task | No |
| Desktop scheduled task | Yes |

Cowork sessions and cloud sessions, including cloud scheduled tasks, don't read that folder on her machine. Desktop scheduled tasks run locally on the machine, so they do load it. With the skill left where it is, a Desktop scheduled task is the scheduling option that finds `reconcile`.